The hooks in anthropics/cwc-long-running-agents need three preparations before a developer relies on them. First, `RESULTS_FILE` should point at the project's actual results file. Second, the evidence-file pattern in `track-read.sh`, which determines what counts as evidence, should be adjusted. Third, `claude` should be run from the directory that contains `.claude/`, because the hooks are not loaded when Claude Code is launched from a subdirectory.